The core architecture in Anthropic's "A guide to the anatomy of effective commerce agents" is one model in a standard agent loop. In that loop the model reasons about a goal, explores context, takes actions through tools, learns procedures through skills, asks clarifying questions, and observes results until the goal is accomplished. The design has no intent router in front that segments the conversation, and it has no set of domain-specific agents behind the model.